When an MCP tunnel starts rejecting MCP traffic right after a certificate was archived, one explanation is that the archived certificate was the tunnel's last non-archived one. Rejection continues until someone adds a new certificate to the tunnel. This state is reachable because archiving the final certificate is a permitted operation for Archive Tunnel Certificate, the beta Claude Admin API endpoint at `POST /v1/organizations/tunnels/{tunnel_id}/certificates/{certificate_id}/archive`. That endpoint is deprecated, with `/v1/tunnels` on the Claude API as its replacement.